**`agent.tool_use`, `agent.mcp_tool_use`, `agent.custom_tool_use`: one event per tool kind**

Claude Managed Agents names its tool-call events after the kind of tool involved.

| Call event | Tool kind | Result event |
| --- | --- | --- |
| `agent.tool_use` | Built-in tool from `agent_toolset_20260401` | `agent.tool_result` |
| `agent.mcp_tool_use` | MCP tool | `agent.mcp_tool_result` |
| `agent.custom_tool_use` | Custom tool | `user.custom_tool_result` |

The last row differs from the others in direction. Its result has a `user.` prefix because the client sends that event to the session.